**Adjusting effort in a long conversation without rewriting the cache**

A developer who wants different effort partway through a long cached conversation on the Claude Messages API can avoid a cache rewrite. Anthropic measured this on October 20, 2026, using about 101,000 tokens (20,000 of them system prompt), a 5-minute cache duration, automatic caching and a system prompt breakpoint. Zero tokens were written and every token was read, exactly as when nothing changed, on Claude Haiku 5.5, Claude Sonnet 5.5, Claude Opus 5.5 and Claude Fable 5.1. The change that produced this result was a per-message effort change.